**Case study: a subagent's translation batch**

An agent on Claude Managed Agents (beta, header `managed-agents-2026-04-01`) was localizing a product catalog with async tools. A subagent called a custom tool, `translate_batch`, that the team's client ran. Meanwhile a second custom tool call, `publish_catalog`, waited for the client's confirmation.

Halfway through the batch, the team wanted the agent to know that German was finished. The call couldn't carry that news, because a call has only one result. The client sent a `user.message` with the update, and the primary thread was its reader even though the subagent had made the call. No wait for idle was needed. The API accepts a message at `requires_action` too, with a few cases in which it still rejects one.

The editor then wanted a summary. Text the agent writes in the same response as a script or a wait might have no `agent.message` event, so the client sent a message asking directly for a report, which makes one more likely while scripts are open.

After reading it, the editor typed "don't publish yet". That message did not decide anything about `publish_catalog`: a message neither allows nor denies a call, and it closes no call and ends no script, except after some stops. Since the call was still awaiting confirmation, the client ended it by denying it. An error `user.custom_tool_result` would have been the wrong event at that stage.

When the batch finished, the client sent its result along with a `system.message`. The team had worded that message to make sense without the results, knowing it can take effect before the agent reads the script's output.